Uninstalling Claude for Android does not automatically cancel an active paid Claude subscription. A Pro, Max, or Ultra subscription has to be canceled as a separate step, by following Anthropic's instructions titled "Cancel your Pro, Max, or Ultra subscription on Claude for Android," available at https://support.claude.com/en/articles/8325617-cancel-your-pro-or-max-subscription#h_916bc20742.